At a logistics company, staff log in to everything through Okta, and nobody has a Google account. Henrik, the identity administrator, has been asked to give them Claude through the company's Google Cloud project, and he doesn't want to create Google identities for them. Claude Desktop on 3P covers this case on Google Cloud's Agent Platform (formerly Vertex AI) with in-app Workforce Identity sign-in, set through the `inferenceVertexWorkforce*` keys.

The approach is for users who authenticate with a third-party identity provider (IdP) such as Entra ID, Okta or Ping. A dispatcher signs in with their corporate identity inside the app. The app runs PKCE against the IdP and then exchanges the ID token at Google STS. Devices need no prerequisite. In Cloud Audit Logs, each user has a per-user identity in the form of a workforce-pool principal.